**Q: Am I right that the board view in Sales Pipeline for GoHighLevel shows how long each deal has been in its stage?**

Yes. The `show-pipeline-board` skill in MakeBox's Sales Pipeline for GoHighLevel plugin for Claude shows the GoHighLevel sales pipeline as a board, and days in stage is one of the four things its description lists. The other three are the stages, the deals and the values. The skill is used when someone asks to see their pipeline, deals, opportunities, stages or what is open. For an explanation of what is holding a deal that has been in one stage too long, the plugin has a separate skill, `find-stuck-deals`.